Before sending many pictures to Claude on Google Cloud's Vertex AI, a developer should total the images in every message of the request, because the cap of 100 images covers the whole request and not one message. File size also needs checking, and the figure to check is the base64-encoded data rather than the original file: 10MB per image is the maximum. The Claude Academy course on Vertex AI lists both numbers among the key limitations of Claude's image handling.